Type hints for transports and proxies come directly from `httpx2` once a project runs on `anthropic` Python SDK 1.x, because the SDK stopped re-exporting them. `httpx2` is the API-compatible fork of `httpx` underneath 1.x. It offers `httpx2.BaseTransport` and `httpx2.AsyncBaseTransport` for transports and `httpx2.Proxy` for proxies, though a URL string also describes a proxy. The names to search for and delete are `anthropic.Transport`, `anthropic.ProxiesTypes`, and the two from `anthropic._types`: `AsyncTransport` and `ProxiesDict`.

```python
import httpx2
from anthropic import Anthropic, DefaultHttpxClient

def make_client(transport: httpx2.BaseTransport) -> Anthropic:
    return Anthropic(
        http_client=DefaultHttpxClient(proxy="http://proxy.example", transport=transport),
    )
```